**Choosing which MCP tools a Managed Agents agent can use**

When an agent in Claude Managed Agents (beta) connects to a Model Context Protocol (MCP) server, every tool that the server exposes is enabled unless you say otherwise. The agent's `mcp_toolset` entry offers two controls: a `default_config` object and a `configs` array of per-tool entries. Each entry identifies its tool by the bare name that the server reports.

**The agent needs only a few tools.** Turn the default off and enable tools one at a time.

```json
{
  "type": "mcp_toolset",
  "mcp_server_name": "github",
  "default_config": { "enabled": false },
  "configs": [
    { "name": "get_issue", "enabled": true },
    { "name": "list_issues", "enabled": true }
  ]
}
```

This suits a server with a large catalog. It is also the right choice when tools that the server operator adds later should stay off until you have reviewed them.

**The agent needs nearly everything.** Leave `default_config` out and switch off the exceptions.

```json
{
  "type": "mcp_toolset",
  "mcp_server_name": "github",
  "configs": [{ "name": "delete_repository", "enabled": false }]
}
```

Here `delete_repository` is unavailable and all other GitHub tools remain on.

**The question is approval, not availability.** Use `permission_policy`, the third field that a `configs` entry accepts alongside `name` and `enabled`. The toolset's default policy is `always_ask`, meaning that a user approves every call. Amazon Bedrock has a different default policy.